**What does a blocked Managed Agents subagent look like on the main stream?**

In Claude Managed Agents (beta), a subagent waiting on your client shows up on the primary thread (the session-level event stream) as a `session.thread_status_idle` event whose stop reason has the type `requires_action`:

```json
{
  "type": "session.thread_status_idle",
  "id": "sevt_01ABC...",
  "session_thread_id": "sthr_01DEF...",
  "agent_name": "code-reviewer",
  "stop_reason": {
    "type": "requires_action",
    "event_ids": ["sevt_01XYZ..."]
  }
}
```

Read it field by field. `session_thread_id` is the thread that is waiting, and `agent_name` names its agent, here `code-reviewer`. The `stop_reason.event_ids` array lists the IDs of the pending events that need something from you, such as a tool permission or a custom tool result. The top-level `id` identifies this status event itself.